**Refactoring note: splitting file retrieval into "collect" and "save" in a Go Claude client**

Files that Claude generates, whether through the code execution tool directly or through an Agent Skill, are referenced by id in the response and fetched in a separate call. The Anthropic Go SDK code divides naturally along that line.

The collecting half walks `response.Content` with a type switch. Two result block types can list files, so both need a case. (A third case, `anthropic.ServerToolUseBlock`, exposes the tool call via `b.Name` and `b.JSON.Input.Raw()`, which is useful for logging but carries no role here.)

```go
var fileIDs []string
for _, block := range response.Content {
    switch b := block.AsAny().(type) {
    case anthropic.BashCodeExecutionToolResultBlock:
        if b.Content.Type == "bash_code_execution_result" {
            for _, output := range b.Content.Content {
                fileIDs = append(fileIDs, output.FileID)
            }
        }
    case anthropic.CodeExecutionToolResultBlock:
        for _, output := range b.Content.Content {
            fileIDs = append(fileIDs, output.FileID)
        }
    }
}
```

The second case deliberately covers `"encrypted_code_execution_result"` too. That type offers no readable stdout, yet its `ReturnCode`, `Stderr` and file list can still be read.

The saving half downloads one id at a time:

```go
save := func(id string) error {
    file, err := client.Files.Download(ctx, id, anthropic.FileDownloadParams{})
    if err != nil {
        return err
    }
    defer file.Body.Close()
    out, err := os.Create(id)
    if err != nil {
        return err
    }
    if _, err := io.Copy(out, file.Body); err != nil {
        out.Close()
        return err
    }
    return out.Close()
}
```

Since `file` is an `*http.Response`, the bytes come from `file.Body`, which must be closed. Errors are checked at four points: the download, the create, the copy and the final `out.Close()`. Call `save` once for every entry in `fileIDs`.